The fresh reviewer who challenges a fix in the Claude Security plugin for Claude Code may report attack paths, and some of them are set aside, for example as pre-existing problems unrelated to the finding. The user sees these flagged as not addressed here, so they are not mistaken for something the fix covers. All reported paths are grouped by their kind, for written patches and declined findings alike, in the per-finding note named `F<n>.md`.